Under `beta:`, the Anthropic CLI (`ant`) keeps these beta resources of the Claude API: agents, sessions, environments, deployments, vaults and memory stores. The prefix is written directly before the resource name. Fetching a single agent, for instance, uses the `retrieve` action on `beta:agents` and passes the agent's ID through `--agent-id`.

```sh
ant beta:agents retrieve --agent-id agent_01...
```